Resource management from sandbox code is one area that the Claude API restrictions on limited sandboxes reach in Claude Managed Agents (beta). When code in a cloud sandbox with `limited` networking can reach `api.anthropic.com`, the restrictions matter for calls that create or update agents, sessions, environments, or deployments. They also matter for saving vault credentials and for changing memory stores with API calls. These are examples, and other kinds of calls are affected too.